**Could someone paste a complete working config? Our gateway takes Bedrock InvokeModel requests and a single key that doesn't expire.**

This goes in the settings file of the self-hosted Claude Managed Agents server:

```yaml
inference:
  provider: gateway
  gateway:
    url: "https://llm-gateway.example.com/v1/model/{model}/invoke"
    format: bedrock-invoke
    model_map:
      claude-sonnet-5: "us.anthropic.claude-sonnet-5"
  credentials:
    supplier: env
    env: { var: LLM_GATEWAY_KEY }
    send_as: { header: x-api-key }
```

`bedrock-invoke` selects Amazon Bedrock's InvokeModel format. `{model}` marks where the model ID goes in the route, and `model_map` translates each Claude API model ID to the ID your gateway expects. `send_as` puts the key in the `x-api-key` header.

The key itself never appears in this file. Store it in an environment variable, here `LLM_GATEWAY_KEY`, and let the settings name that variable.